A materials scientist left a week-long Python fit running in `tmux` on a cluster login node. Two days later he started another Claude Science chat on the same machine, connected over SSH, and the fit broke because its packages were gone.

This is Claude Science's disk cleanup. When SSH chats don't share package environments, as on a machine that uses Slurm or a network home folder, starting a chat can delete inactive chats' Python and R packages to free disk space. Work files stay. If he returns to one of those chats, Claude reinstalls the packages, except any that were added with shell commands.

A program still running with those packages can break in the cleanup. To prevent that, he asks Claude to create a separate environment for a long-running program before starting it: "Create a separate environment for this fit, then start it in `tmux`."